**What should I tell suppliers who send us PDFs for Claude to read?**

*We get price lists from dozens of vendors: fancy script typefaces, faint print, the odd upside-down page. I assumed input quality didn't matter much to the model.*

It matters, so give suppliers three requests. Documents should use standard fonts, the text should be clear and legible, and every page should be rotated to proper upright orientation. These are best practices for optimal results with PDF support on the Claude API, where each page reaches the model as an image along with its extracted text. Add a format requirement to the same note: files must be standard PDFs with no passwords or encryption.